**Rakuten, TELUS and Zapier compared: three customer results cited by Anthropic**

Anthropic's article "Eight trends defining how software gets built in 2026," dated January 21, 2026, cited three companies as examples of organizations balancing agent autonomy with human oversight. Each result measures something different.

| Company | Scope of the example | Figures Anthropic reported |
|---|---|---|
| Rakuten | One complex technical task given to Claude Code | Seven hours of autonomous work, 99.9% numerical accuracy |
| TELUS | Output and time saved across teams | Over 13,000 custom AI solutions, engineering code shipped 30% faster, over 500,000 hours saved in total |
| Zapier | Adoption across the entire organization | 89% AI adoption, 800+ agents deployed internally |

Rakuten's case is a single test. Its engineers asked Claude Code to implement an activation vector extraction method in vLLM, a codebase of 12.5 million lines, and the figures describe how long the job took and how accurate the result was. The TELUS numbers are cumulative and describe what its teams built and how much faster they shipped. Zapier's numbers describe breadth of use, covering the whole organization.

Anthropic presented these cases alongside an argument about people. In its view, the organizations pulling ahead are not removing engineers from the loop; they are making engineer expertise count where it matters most.